`voyage-finance-2`, `voyage-law-2`, `voyage-multilingual-2` and `voyage-healthcare-2` were four specialized embedding models from Voyage AI that the Claude Cookbooks embeddings guide marked as "coming soon". The guide listed them after stating that Voyage was actively developing more advanced and specialized models. They appeared separately from the two recommended models in the guide, `voyage-2` and `voyage-code-2`.